Maintainers of an open-source weather widget want an agent to fix failing date-formatting tests. Their first idea was a system prompt telling it to clone the project by hand at the start of every run.

Claude Managed Agents has a resource for this, `github_repository`, which places a repository on the sandbox's disk. It takes the repository URL, and `mount_path` and `checkout` are optional. The access token, `authorization_token`, is supplied at session setup, one for each repo mount.

The mount is filesystem-only, so it cannot open a pull request. To deliver the fix as a PR, the agent also needs the GitHub MCP server: it edits files in the mount, pushes a branch through `bash`, and opens the PR with the MCP `create_pull_request` tool.